A tool name written in a prompt is not a guarantee that the task has that tool. For this reason a sub-agent translates each name into something it is permitted to use: `web_search` and `web_fetch` only with permission, and likewise the `biorxiv`, `chembl` and `fda` connectors. If a prompt mentions some other tool that is absent or off limits, the sub-agent skips it. The names being translated, including `clinical_trials`, `pubmed` and `WebSearch`, come from the `prompts/` folder of the Clinical Trial Forecast skill in anthropics/life-sciences.